**What is Pyvar Market Risk?**

Pyvar Market Risk is a plugin listed in the Claude marketplace on claude.com. Its listing offers 71 market-risk functions and summarizes them as "VaR, ES, stress, Greeks, P&L attribution, backtesting, GARCH, FRTB SA/IMA". VaR stands for Value at Risk and ES for Expected Shortfall, both measures of potential portfolio loss. Greeks are price sensitivities, and P&L means profit and loss. GARCH is a family of volatility models. FRTB SA/IMA refers to the standardised approach and the internal models approach under the Fundamental Review of the Trading Book.